**Q: I just added a new organization in Claude for Government and want to move 200 people into it this afternoon. The web import will work there like everywhere else, correct?**

Don't count on it. The Claude for Government Web import isn't always enabled in an organization that you add, so test with one person:

1. Move a single user into the new organization.
2. Have them start an import in Claude Desktop.
3. If Claude Desktop doesn't offer the import, ask your Anthropic representative to enable it before you move in everyone else.

The order matters for disruption as well. When Anthropic enables the import, Claude Desktop asks anyone already in that organization to restart within your restart deadline.